Giving Claude tools that you provide yourself, or tools that live on an MCP server within your own network, is possible when a Claude Managed Agents session runs in a self-hosted sandbox (beta). The process that already claims the session and executes tool calls on your host can serve them as well. In Managed Agents terms, these are custom tools served from the worker.